**Worked Example: Moving Claude Science Work Off a Lab Server**

Priya ran the standalone Claude Science app on her lab's remote server. The app has closed, and she wants her projects in Claude.

She first stops the app on the server:

```
claude-science stop
```

Next she locates the data folder. The app uses `.claude-science` in the home folder unless another location was chosen. Priya once changed it in Settings, so she opens `.claude-science/config.toml` and reads the line beginning with `data_dir =`. (The app shows the same location in Settings > Storage > Data location.) She also finds an **orgs** folder with earlier projects still inside `.claude-science`, which means she has two locations to add, one at a time.

Copying from a server is an option only if the institution's data policies allow it. Hers do, so she copies each **orgs** folder to her laptop, opens claude.ai/move-claude-science, and chooses a copied folder and the projects she wants. Then she repeats this for the second folder.

Her projects arrive with their chats and files. Project memory can come too, unless the organization has HIPAA compliance enabled. Her remote compute connection is one of the connections that need setting up again, and an admin may need to allow remote compute first.

With Claude Science (beta) turned on in Claude, Priya has nothing to install. Code runs in the cloud by default, and her work follows her between computers, alongside the chats, skills, and connectors she already had in Claude. She can start a long job on the server and check on it from the Claude mobile app. On Team and Enterprise, an admin may need to turn on some of these features, and some aren't available to every organization.